"Do I need a timer that logs in again every ten minutes?" asks the developer of a chess-coaching site's game annotator. The service authenticates to the Claude API with its SPIRE identity, and the team's federation rule contains `"token_lifetime_seconds": 600`.

No timer is needed when using an Anthropic SDK. Workload Identity Federation with SPIFFE involves two separate tokens. The workload presents a JWT-SVID, the signed identity token issued by SPIRE. Anthropic's token exchange returns an Anthropic access token.

`token_lifetime_seconds` governs only the second one, so 600 is the lifetime in seconds of the access token, and the SDK refreshes that token automatically before it expires. The JWT-SVID's lifetime is unaffected by the rule. It is configured on the SPIRE side, through `default_jwt_svid_ttl` or an override on a registration entry.